An architecture firm's drawing-archive tool should pop up a desktop dialog before its agent does certain things. The developer searched the Claude Go SDK for a ready-made helper that makes the yes-or-no choice and found none.

In the Claude Managed Agents stream loop, that choice belongs to application code. The loop calls `approve(current)` when an event's `EvaluatedPermission` is `anthropic.BetaManagedAgentsAgentEvaluatedPermissionAsk`, meaning a tool call is paused. The developer writes `approve`: it takes the `anthropic.BetaManagedAgentsStreamSessionEventsUnion` event and returns a `bool`. The answer can come from a person or from the application's own rule, and it is a denial when the run is unattended.

```go
func approve(e anthropic.BetaManagedAgentsStreamSessionEventsUnion) bool {
    if !archivistAtDesk() { // app code
        return false // unattended: deny
    }
    return showDialog(e.ID) // app code: asks the person
}
```

The returned value selects the allow or deny `Result` for the `OfUserToolConfirmation` event that the loop sends.